In the buying-committee workflow of the Common Room plugin's account-research skill (Anthropic's knowledge-work-plugins repository), Claude names gaps by checking known contacts against the roles the deal needs. Those roles come from the company context, meaning what the user's company sells and to whom, or from asking the user. A champion who has left the company gets flagged. For each gap, Claude searches Prospector contacts at the account's domain, filters by title and seniority, and shows two or three candidates with their title and why they fit.